Amara supports the Macs at a veterinary clinic group and has a maintenance window tonight. She wants to reinstall Claude Desktop from the `.pkg` so that staff with standard accounts get updates without an administrator prompt. Her check shows that the download link serves a version above 7.37095.0, but some Macs in this third-party (3P) deployment run something newer still.

For those Macs, she should wait. The version served at `https://claude.ai/api/desktop/darwin/universal/pkg/latest/redirect` has to meet two conditions before she deploys over an earlier install. It must be 7.37095.0 or later, and it must be at least as new as the app on the Mac. An older package would leave the newer app unchanged while macOS reports success.

Amara can recheck later by sending a `GET` request to the link without following the redirect and reading the version in the `Location` header.